# How to Plan and Check a New Connector with DataHub Skills

The DataHub Skills plugin for Claude has tools for the planning and checking stages of building a DataHub connector. The steps below match each stage to the skill, command or agent that the plugin's marketplace listing describes for it.

1. **Plan the connector.** Run `/connector-planning` to research the source system, map entities, design the architecture and create a planning document. The datahub-connector-planning skill covers this ground as well. It classifies the source system, researches it either through a dedicated agent or inline, and generates a blueprint file named `_PLANNING.md` that includes entity mapping and architecture.

2. **Gather research.** The connector-researcher agent studies source systems for connector development. It collects documentation, finds similar connectors, identifies entity mappings and assesses how complex the implementation will be.

3. **Load the standards.** Run `/load-standards`, which reads the golden connector standard files and confirms that every one has been loaded.

4. **Validate.** The connector-validator agent runs the validation scripts it is provided, analyzes their output and reports results. Its verification steps include extraction verification, capability checks and code quality gates.

5. **Review the code.** Run `/connector-review` to check the connector for standards compliance and quality. The datahub-connector-pr-review skill measures an implementation against 22 golden standards, looking at compliance, code quality, silent failures, test coverage, type design and merge readiness.